**How many messages belong in the request after a tool call, and in what order?**

*I have Claude's tool call and my function's output. How do I assemble the next Messages API body?*

For one question and one tool call there are three messages: the original `user` question, an `assistant` message holding the first response's `content`, and a `user` message with the result. The second request also repeats `model`, `max_tokens` and `tools` from the first. With `claude-opus-5-6`, the array is:

```json
"messages": [
  { "role": "user", "content": "What should I pack for Lands End today?" },
  {
    "role": "assistant",
    "content": [
      { "type": "thinking", "thinking": "", "signature": "EosnCkYICxIMMb3L" },
      {
        "type": "tool_use",
        "id": "toolu_01T1x1fJ34qAmk2tNTrN7Up6",
        "name": "get_weather",
        "input": { "city": "San Francisco" }
      }
    ]
  },
  {
    "role": "user",
    "content": [
      {
        "type": "tool_result",
        "tool_use_id": "toolu_01T1x1fJ34qAmk2tNTrN7Up6",
        "content": "Morning fog, then sun. High of 64°F, wind 15 mph."
      }
    ]
  }
]
```

The assistant message keeps both the thinking block and the `tool_use` block.